**Briefing: the Claude Code Base Action**

*What it is.* The Claude Code Base Action is a GitHub Action that runs Claude Code inside GitHub Actions workflows, and any custom workflow can be built on top of Claude Code with it. Teams that simply want to tag @claude in issues and pull requests out of the box are directed by its README to a different project: the Claude Code action and GitHub app at anthropics/claude-code-action.

*Where it is developed.* The repository anthropics/claude-code-base-action is an automated mirror. Its contents come from the `base-action` directory of anthropics/claude-code-action. Issues and pull requests should not be submitted to the mirror, and both belong in the main anthropics/claude-code-action repository.

*How it is called.* A workflow step refers to the action as `anthropics/claude-code-base-action@beta`. The prompt goes under `with:`, either written directly in the `prompt` input or given as a file path in the `prompt_file` input.

*How it authenticates.* A step can supply an Anthropic API key through `anthropic_api_key`, or a Claude Code OAuth token through `claude_code_oauth_token` instead. In the README's examples, each value is read from a secret, `ANTHROPIC_API_KEY` or `CLAUDE_CODE_OAUTH_TOKEN`.

The first step below pairs a direct prompt with an API key, and the second pairs a prompt file with an OAuth token.

```yaml
- name: Run Claude Code with direct prompt
  uses: anthropics/claude-code-base-action@beta
  with:
    prompt: "Your prompt here"
    anthropic_api_key: ${{ secrets.ANTHROPIC_API_KEY }}

- name: Run Claude Code with prompt file
  uses: anthropics/claude-code-base-action@beta
  with:
    prompt_file: "/path/to/prompt.txt"
    claude_code_oauth_token: ${{ secrets.CLAUDE_CODE_OAUTH_TOKEN }}
```